Mei keeps the tooling inventory for a university research computing group. A postdoc has asked to add a database helper to Claude, and Mei wants to record every piece it contains and where it runs.

The helper is the Couchbase plugin from the Claude marketplace, and its listing itemizes five pieces under "What's included." The first is Couchbase, the MCP server that connects the plugin to a Couchbase cluster, marked "Runs on your computer." The other four are skills, each aimed at one kind of task:

- `couchbase-data-modeling` designs document models.
- `couchbase-mcp-setup` guides configuration of the MCP server.
- `couchbase-natural-language-querying` turns plain-English questions into read-only SQL++ queries.
- `couchbase-query-optimizer` diagnoses and tunes slow queries.

Mei's inventory entry thus lists one server, running on the postdoc's own computer, and four named skills.